**Forum answer: "Can I push the failed turn back into my PHP tool runner?"**

*The question.* A developer using the beta tool runner in the Claude PHP SDK saw a run end with the stop reason `schema_enforcement_failed`. The plan was to add that assistant turn back with `pushMessages()` so the conversation could carry on from it.

*The answer.* Leave that turn out. The stop reason, available on models later than Claude 5.5, signals the rare case where Claude's response didn't match your schema. Normally the runner doesn't execute the tool calls in such a turn. The PHP and TypeScript runners make an exception: if the failed turn becomes the last message through `pushMessages()` or `setMessagesParams()`, they run its calls. Your plan would execute exactly the calls that were being held back.

Three related points are worth checking while you are in that code.

First, read the stop reason on the final message of every run, since that is where the mismatch shows up.

Second, any place where your PHP code executes a tool call directly, without handing it to the runner, needs a guard. Confirm that the stop reason is `tool_use` before running anything. A turn can contain a tool call and still have stopped for a schema failure.

Third, look at the release date of your SDK. Versions released before August 26, 2026 can run the calls of a failed turn by themselves, even a call that Claude hadn't finished. Moving to the latest version of the SDK removes that exception.

If you change the runner's messages inside the loop for other reasons, pass `maxIterations` in PHP to bound the loop, and make the changes conditional so that a turn with no tool calls still ends it.